A C# kiosk app in a hotel lobby answers guest questions about weather and simple totals. The screen should show one finished reply, and the developer is unsure where the runnable tools go in the call.

The beta tool runner in Anthropic's C# SDK fits, since it runs the tools Claude requests and handles the request/response cycle. `client.Beta.Messages.ToolRunner(...)` takes two arguments: a `MessageCreateParams` first, and the list of tools as a separate second argument. Awaiting `runner.RunUntilDoneAsync()` then returns the final message. With `getWeatherTool` and `calculateSumTool` already defined:

```csharp
var client = new AnthropicClient();
var runner = client.Beta.Messages.ToolRunner(
    new MessageCreateParams
    {
        Model = Model.ClaudeOpus5_6,
        MaxTokens = 1024,
        Messages =
        [
            new BetaUserMessageParam
            {
                Content = "What's the weather like in Paris? Also, what's 15 + 27?",
            },
        ],
    },
    [getWeatherTool, calculateSumTool]
);

var finalMessage = await runner.RunUntilDoneAsync();
foreach (var block in finalMessage.Content)
{
    if (block.TryPickText(out var textBlock))
    {
        Console.WriteLine(textBlock.Text);
    }
}
```